**What Summarize leaves untouched in Claude Code**

The Summarize options in the Claude Code rewind menu, **Summarize from here** and **Summarize up to here**, compress part of the conversation into a summary. They do not change any files on disk. The original messages are not discarded either: they stay in the session transcript, which means Claude can still reference the details. You reach both options by running `/rewind` and selecting a prompt.